Keyword matching decides which tools a car-rental fleet assistant offers on each request. A follow-up that carries only database rows matches no keywords, so the list would come out empty.

For programmatic tool calling on the Claude API, that logic should be skipped on continuations. In this feature, Claude Opus 5.6 calls your tools from code in a code execution container, and the code waits while you supply results. Resend the original `tools` array, for two reasons. The paused code resumes only if the code execution tool (version `code_execution_20260120` or later) is still listed:

```python
{"type": "code_execution_20260120", "name": "code_execution"}
```

In addition, whatever definitions the continuation carries are the ones available to Claude and to the running code for the remainder of the turn. Save the array from the first request and reuse it.